# How to Trace Data Quality Flags to Profile Checks in /explore-data

`/explore-data`, a skill in the data plugin of Anthropic's knowledge-work-plugins repository, profiles a dataset's columns and then flags potential quality problems. Several flags can be read against specific lines of the profile.

**For encoding issues, read the string checks.** The skill defines these issues as mixed case in categorical fields, trailing whitespace and inconsistent formats. Its string column checks are:

```
min length, max length, avg length
empty string count
pattern analysis (do values follow a format?)
case consistency (all upper, all lower, mixed?)
leading/trailing whitespace count
```

**For suspicious dates, read the date checks.** Future dates in historical data are listed as suspicious values. Date and timestamp columns are profiled for:

```
min date, max date
null dates
future dates (if unexpected)
distribution by month/week
gaps in time series
```

**For true/false flags, read the boolean checks.** These give the true count, false count, null count and true rate.

**For odd values, look for placeholders and wrong signs.** The skill flags obvious placeholders, for example "N/A", "TBD", "test" and "999999", along with negative amounts where only positive ones are expected.

**For cardinality, meaning the number of distinct values, compare what a column holds with what it should hold.** A column that ought to be high-cardinality but is not, such as a "user_id" with just 50 distinct values, is flagged. So is a column that should be categorical yet has too many distinct values.

**For duplicates and skew,** the skill says to check whether a natural key exists and contains duplicates, and to flag extremely skewed numeric distributions that could affect averages.